Dropping old tool results and managing earlier thinking blocks are separate jobs, and the Claude API gives each its own strategy name. For tool results, a developer asks for `clear_tool_uses_20250919`. For thinking blocks, the name is `clear_thinking_20251015`. The dates in the two names differ from each other and from the date in the beta header that enables both, `context-management-2025-06-27`. Python SDK calls pass that header through `betas`:

```python
betas=["context-management-2025-06-27"]
```

The feature that these strategies belong to is context editing, which is in beta.